`headersHelper`, the auth helper for MCP servers in Claude Code, was improved in version 2.1.193. When a tool call returns 401 or 403, the helper now re-runs and reconnects automatically. Version 2.1.193 brought a second change to MCP authentication as well: a notice shown at startup when MCP servers need authentication, which points the user at the `/mcp` menu.